Survey responses have come back to a city planner, who suspects that some questions were skipped often and that a few odd answers are hiding among thousands of normal ones. The `/explore-data` skill in the data plugin of Anthropic's knowledge-work-plugins repository applies the same checks to every column, whatever its type. It reports the null count and null rate, which show how many answers are missing. It reports the distinct count and the cardinality ratio, which is distinct values divided by total rows. It lists the most common values, the top 5-10 with their frequencies. It also lists the least common values, the bottom 5, to spot anomalies. The null rate answers his question about skipped questions, and the bottom-5 list is where rare, odd entries are meant to show up.